**Q: For a background in Zoom immersive mode, I just hand `drawImage` a base64 string, right?**

No, base64 is the wrong format. The Zoom Apps SDK method `drawImage`, which adds backgrounds, overlays or borders, takes a standard JavaScript `ImageData` object. The Zoom plugin's immersive-mode guide in Anthropic's knowledge-work-plugins repository produces one by drawing on a canvas and calling `ctx.getImageData()`. The response contains an `imageId`, which should be saved so that the image can be removed later with `clearImage()`.

```javascript
const canvas = document.createElement('canvas');
canvas.width = 1280;
canvas.height = 720;
const ctx = canvas.getContext('2d');
// ... draw on canvas ...
const imageData = ctx.getImageData(0, 0, canvas.width, canvas.height);

const { imageId } = await zoomSdk.drawImage({
  imageData,
  x: 0, y: 0,
  zIndex: 0
});
```